**Q: Parent and child spans still confuse me. If my Go function has its own OpenTelemetry span and calls Claude through the Anthropic SDK, which span ends up inside which?**

Think of three nested boxes. Your application's span is the outer box, the Anthropic SDK's span sits inside it, and the Claude API's span sits inside the SDK's. You get that shape by making the SDK call from within your span:

```go
ctx, span := otel.Tracer("my-service").Start(ctx, "summarize_issues")
defer span.End()

message, err := client.Messages.New(ctx, params)
```

`Start` returns a new `ctx`, and that is the one the SDK call must receive. For the API span to join, Go also needs a propagator registered with `otel.SetTextMapPropagator(propagation.TraceContext{})`.